`compact-2026-09-04` is the beta header that on-demand compaction requires on the Claude Messages API. On-demand compaction is a beta feature in which an application sends its conversation with the `compaction` parameter and Claude returns a summary, as a single `compaction` block, in place of a reply. The request includes the header together with this field:

```json
"compaction": {"type": "summarize"}
```

Every later request that carries the signed `compaction` block needs `compact-2026-09-04` as well.